`claude_project_file_uploaded` and `claude_project_document_uploaded` are Activity Feed activities that can carry `purview_sensitivity_labels`, the Compliance API field for Microsoft Purview sensitivity labels (beta, Claude Enterprise). They matter for project files because file metadata and chat messages always leave that field absent or `null` for such files. The feed might show a label that those responses lack, but not for every format. Word and PowerPoint files in a project on claude.ai reach Claude only as text and have no labels in the feed.